At two in the morning, the on-call developer of a game studio's build-fixing agent finds the worker's key committed to a repository. She plans to cancel it, but she worries that a copy might keep working for hours afterward, until some cached login expires.

Her agent uses Claude Managed Agents (beta) with a self-hosted sandbox, and the leaked value is the environment service key, `ANTHROPIC_ENVIRONMENT_KEY`. A worker presents this key to poll its environment's work queue and to submit results to sessions. Revocation of the key is validated on every request, which means it takes effect on the worker's next call.

She should revoke the key right away and generate a replacement. Her own worker is affected by the revocation on its next call too, so it needs the new key, which she stores in a secrets manager.